"Renders" and "cleared" are the two terms that describe the state of a turn-scoped system message in the Claude Messages API, meaning a `role: "system"` message with `clear_at: "next_user_message"`. A message renders when the model receives its text. It is cleared when it is still present in the `messages` array but its text no longer goes to the model. The switch happens once a later user message exists. Turn-scoped messages are in beta and need the `mid-conversation-system-clear-at-2026-08-21` header.